For a QA product that clicks through customers' checkout flows, an engineer has started writing separate tool definitions by hand: one to open a URL, one to click, one to capture the screen. The list keeps growing.

Claude Platform already defines these. The browser use tool is an Anthropic-defined client toolset, meaning Anthropic specifies the tools and the engineer's application executes them. A single entry in the `tools` array of a Messages API request gives Claude 27 member tools by default, among them `navigate`, `read_page`, `left_click`, and `screenshot`. Enabling the optional members adds four more.

```json
{"type": "browser_toolset_20260801"}
```

That one entry replaces the hand-written definitions for those actions. The engineer's remaining work is the code that carries out each member call in the product's own browser automation.